Owen, a consultant for a chain of veterinary clinics, has shortlisted three example Zoom chat bots. They look alike at first glance, and he needs a consistent way to tell them apart.

Under the heading "What to Compare," the Team Chat sample comparison in the partner-built Zoom plugin for Claude (in Anthropic's knowledge-work-plugins repository) lists five things to examine across Team Chat or chatbot samples:

1. OAuth flow type and token handling, which concern authorization.
2. Webhook signature verification approach, meaning how incoming events are checked.
3. Message card rendering support.
4. Persistence model, or where state is kept: in-memory, file or database.
5. Local development strategy: tunnel, mock events or replay fixtures.

Owen can open each candidate, write down its answer for all five points, and compare the results with what the clinics' bot needs before he builds his own integration.